Marta maintains a support bot written in TypeScript. After she moved it to version 0.1.0 of the Claude Agent SDK for TypeScript, she found two problems. Her code still filled in two separate prompt fields, one to replace the instructions and one to add to them, and the agent no longer received Claude Code's standing instructions.

Both came from changes in 0.1.0. That release merged `customSystemPrompt` and `appendSystemPrompt` into one field, `systemPrompt`, for simpler configuration. It also stopped including the Claude Code system prompt by default, which gave developers full control over agent behavior.

Marta's fix was to move her prompt configuration into `systemPrompt`. A support bot with its own instructions needed nothing more. Had she wanted the Claude Code system prompt back, she would have had to set it explicitly, because from 0.1.0 the SDK no longer supplied it unasked.